**How do I activate an external storage entry with the Anthropic TypeScript SDK, and how do I get rid of one? Do both give me the same object back?**

They return different types. Both methods are in beta on `client.beta.organization.externalStorage` and take the storage ID followed by a params object.

`activate(externalStorageID, { ...params })` is a dedicated method that calls POST /v1/organizations/external_storage/{external_storage_id}/activate and returns a `BetaExternalStorage`. `delete(externalStorageID, { ...params })` calls DELETE /v1/organizations/external_storage/{external_storage_id} and returns a `BetaDeletedExternalStorage`.

```ts
const storage = client.beta.organization.externalStorage;

const active = await storage.activate(externalStorageID, { ...params });  // BetaExternalStorage
const deleted = await storage.delete(externalStorageID, { ...params });   // BetaDeletedExternalStorage
```